**Q: My understanding is that when a feature involves personal data, the product-legal launch review just writes "PIA needed" in the memo and leaves the rest to me. Correct?**

No, the skill rules that out. In Anthropic's claude-for-legal repository, the product-legal launch-review skill says: "Don't just note "PIA needed" — trigger it." PIA stands for privacy impact assessment, and DPIA for data protection impact assessment.

When a launch touches personal data, Claude is told to run privacy triage first:

```
/privacy-legal:use-case-triage [feature]
```

If that triage returns PIA REQUIRED or DPIA MANDATORY, Claude is told to run the generation command:

```
/privacy-legal:pia-generation [feature]
```

The second command is conditional on one of those two triage results.